How long can a developer wait before collecting the output of an asynchronous Claude batch? The window is 29 days, and the clock starts when the batch is created. This is the result availability period of the Message Batches API (`POST /v1/messages/batches`), so time spent processing a batch uses up part of those 29 days.